After a merger, an online-course company is moving its back end off Amazon's cloud, and the team has not yet chosen between Google's and Microsoft's. One service has Claude turn syllabus text into fixed fields, and its developer wants to know whether either choice takes that ability away or leaves it in beta.

The ability is called structured outputs: Claude's response follows a JSON schema sent with the request. The feature is stable, and it has stable status on each of these platforms:

- Claude API
- Amazon Bedrock
- Amazon Bedrock (bedrock-runtime)
- Claude Platform on AWS
- Claude Models on Google Cloud (Anthropic managed)
- Claude Models on Google Cloud (Google managed)
- Microsoft Foundry

Both destinations are on the list, as are the AWS options being left behind. Wherever the service lands, it still needs to call a model that supports structured outputs, for example `claude-opus-5-6` or `claude-sonnet-5-6`.